Before a holiday sale, the platform engineer at a furniture retailer has two chores. He needs to know how close the shopping assistant has come to its Claude ceilings, and he is tired of clicking through the Claude Console to adjust caps for each team's workspace.

Both chores belong to the Rate Limits API in the Claude Admin API. To review headroom, meaning the gap between usage and the limit, he takes past usage from the Usage and Cost Analytics API and compares it with the configured limits that the Rate Limits API returns.

For the workspaces, his provisioning automation can audit the overrides, which are limits stored on a workspace, and confirm that they match what it expects. The same automation can set and clear each workspace's limits from code, which replaces the manual Console edits.